**We already went through the data handling terms for Claude's structured outputs. Are strict tools under a different set of terms that we'd have to learn separately?**

The same terms cover both. Structured outputs (validated JSON responses) and strict tool use (`strict: true` on a tool, which makes its inputs follow your JSON Schema) run through one grammar pipeline on the Claude API. The zero data retention terms you read for structured outputs therefore extend to strict tools: only the JSON schema is cached, for up to 24 hours since last use, while your prompts and Claude's outputs are not stored.

The caveats hold for strict tools too. Zero data retention eligibility is qualified, with restrictions on Covered Models, and for HIPAA, protected health information must stay out of schema definitions.